The Anthropic SDK for Go, the library that gives Go applications access to the Claude API, keeps its documentation at platform.claude.com/docs/en/api/sdks/go. The CONTRIBUTING.md file in the anthropics/anthropic-sdk-go repository on GitHub names that address under its heading on contributing to documentation, and it gives one instruction for anyone who wants the documentation changed: open an issue.